Staff at a law office complained about Tuesday's Zoom meeting, and Daniel, the IT support technician, wants a summary for the people who attended that meeting. He needs to know which request to send.

The Zoom QSS API has an operation for it, recorded in the QSS reference of the partner-built Zoom plugin for Claude (anthropics/knowledge-work-plugins). Its summary reads "List meeting participants QoS Summary", and the request is:

```
GET /metrics/meetings/{meetingId}/participants/qos_summary
```

Daniel replaces `{meetingId}` with the meeting's identifier and puts the base URL `https://api.zoom.us/v2` in front. The operation is filed under the Dashboards tag, and its operation ID, the name that identifies it in Zoom's OpenAPI document, is `dashboardMeetingParticipantsQOSSummary`. The reference advises checking the Zoom API Hub operation page for the exact scopes before implementation, because scopes are defined per operation.